Shadow mode, the rollout percentage and **Limit by role** all apply to Inference hooks file checks, the Claude Enterprise beta that has an organization's AI security server allow or deny claude.ai uploads. File checks also share their connection with prompt checks: requests go to the same endpoint and use the same signing secret. The **Failure handling** setting, which decides what happens when the server doesn't answer, is common to both kinds of check.